**We're a small legal team and our AI playbook has holes in it. If I triage something with the ai-governance-legal plugin and the playbook never addressed the deciding question, I assume Claude fills in a sensible default by itself?**

No, it is told to ask you. Under the use-case-triage skill in the ai-governance-legal plugin (anthropics/claude-for-legal on GitHub), when a proposed AI use case turns on a criterion that the playbook doesn't define, Claude names the gap and requests your default position. The scripted wording begins: "Your playbook doesn't cover [specific question]. What's your default position?" Claude then says that it will add your answer to the practice profile, `~/.claude/plugins/config/claude-for-legal/ai-governance-legal/CLAUDE.md`, so that the next triage is consistent with this one.